Oleg writes a row to an insurance agency's activity log for each call event from the embedded phone. Two questions bother him: how to avoid recording the same event twice, and what his code should do with a kind of message it has never seen.

Both are covered in the operational notes of the Smart Embed postMessage bridge example, in the partner-built Zoom plugin's phone skill (anthropics/knowledge-work-plugins repository). The first note is to persist `event.id`, if it is present, for idempotency, meaning that handling an event again has no extra effect. The condition matters, since Oleg cannot count on every event carrying an id.

The second note is to keep the event dispatcher, the code that routes Zoom Phone Smart Embed messages by `type`, tolerant of new event types. The example does this with a `switch` whose `default` case only breaks, so unrecognized types are ignored.